Teacher guidance and student tasks belong in separate documents when Claude differentiates an English language arts lesson for below-, at- and above-level students. One plan addressed to the teacher spans every level, and three student-ready materials stay free of teacher notes, look-fors and rationale. Producing three documents, one per level, that blend both kinds of content is treated as a specific failure mode. This requirement is rule R1 of the ELA reference in Anthropic's `k12-lesson-differentiation` skill.